An intermediate `cache_control` breakpoint, added every ~15 positions in a long turn, guards against silent prompt cache misses on the Claude API. Breakpoints search back no more than 20 positions for a prior entry. Long sequential tool loops or many text and image blocks can add more than that in one turn, leaving the next request unable to find the previous cache, with no error raised. An alternative fix is to put the marker on a block within 20 positions of the previous turn's last cached block.